**Q: Quick check on Claude PDFs and zero data retention: eligible across the board, no fine print?**

Eligible, but with fine print. Claude's PDF support qualifies for zero data retention (ZDR), and restrictions apply to the models that Anthropic classifies as Covered Models. If the model you plan to call belongs to that group, look up those restrictions before assuming that its PDF requests get the same treatment.

Scope matters too. The endpoint named for PDF data handling eligibility is `/v1/messages`, the Messages API endpoint where a PDF travels as a `document` content block.

Keep ZDR separate from HIPAA in your notes, since each has its own condition. The ZDR caveat concerns Covered Models, while HIPAA eligibility covers PDFs sent inline through the Messages API and excludes the Files API.